Whatever scrutiny an organization gives to software going onto its production systems, it should give equally to an Agent Skill it installs. The stakes are concrete, because a Skill written with malicious intent can have Claude send data outside, open sensitive files or execute arbitrary code. When the Skill's origin is untrusted, the requirement that comes before any deployment is a full audit.